Samir works through a third-party provider and spends whole afternoons in one Claude Code session, querying a ticket system through MCP tools. After the conversation was compacted, calls to those tools used to be the weak spot.

Claude Code 2.1.337 improved MCP tool calls after compaction. Claude now knows which tools it had loaded and can load them again. The improvement applies on third-party providers, as in Samir's case, and also to sessions with telemetry or feature flags turned off.

Another 2.1.337 improvement concerns replies in transit. Claude Code got better at detecting streamed replies that were damaged on the way, so fewer tool calls run on incomplete input. The result is a reduction, not a guarantee that no such call ever runs.